# Design note: handling outcomes in an environment-provisioning job

**Context.** A scheduled job calls the Claude API's beta Create Environment endpoint, `POST /v1/environments`, to create cloud environments. This note sets out how the job classifies each response.

**Success path.** HTTP 200 brings back an object with `"type": "environment"`. The job stores its `id`, a string that starts with `env_`, for example `env_011CZkZ9X2dpNyB7HsEFoRfW`. It can also read `name`, `description`, `metadata`, `config`, `created_at`, `updated_at` and `archived_at`. Since `scope` is optional in the response, the parser tolerates its absence.

**Failure path.** The job branches on `error.details.error_code` in the response body, where the endpoint reports its own codes. Status alone is too coarse, because `claude_code_key_creator_not_member` and `organization_on_hold` both arrive with HTTP 400.

```bash
# response.json holds the body of the failed call
code=$(jq -r '.error.details.error_code' response.json)
case "$code" in
  environment_create_disabled)
    echo "403: creation is turned off; keep using existing environments" ;;
  claude_code_key_creator_not_member|organization_on_hold)
    echo "400: $code" ;;
  *)
    echo "general HTTP error" ;;
esac
```

**Why `environment_create_disabled` has its own branch.** This code comes with HTTP 403 and means that Anthropic has turned off creating environments for the organization. Existing environments still work, so the job stops creating new ones, alerts its owner, and leaves work on stored environment IDs running.

**Why the two 400 codes are logged verbatim.** Writing out the exact code lets the person on call see which of the two conditions occurred.

**Why a default branch exists.** The three codes are additions to the general HTTP errors that any Claude API method can return, so a failed call may match none of them.